# Team upgrade checklist for Claude Code 2.1.349

Use this list when moving a team to Claude Code 2.1.349, which shipped on December 16, 2026. Each item names what changed and who needs to act.

- [ ] **Self-hosted runner owners: rename clashing agents.** In a breaking change, sessions lacking workspace trust started to ignore a repository's agent named like a built-in one (`Explore`, for example), together with its tool and turn limits.
- [ ] **Project maintainers: tell people to install plugins.** When a project's `extraKnownMarketplaces` (its additional plugin marketplaces) were set up, interactive sessions no longer loaded uninstalled plugins from its `enabledPlugins` list. Installing the plugins or running `/reload-plugins` resolves it.
- [ ] **Sandbox users on macOS and Linux: review shell setup.** Startup files were changed to run in an empty folder, leaving project-only aliases and functions unloaded. Claude Desktop users lost variables too and should set `env` in settings.
- [ ] **Anyone trusting only a subfolder: expect `git` prompts.** Outside auto mode, Claude began asking before `git status`, `git diff` and `git log` where only a folder inside the repository was trusted. Trusting the top folder is the fix, or `--add-dir ~` when that top folder is your home.
- [ ] **Designers: update workflows.** Following the closure of standalone Claude Design, `/design-sync` was limited to publishing Design System artifacts. Three commands were removed: `/design-login`, `/design consent` and `/design revoke`.
- [ ] **MCP users: consider the events beta.** Subscribing to events from MCP servers, which connect external tools to Claude, arrived as an opt-in beta for Pro, Max and Ultra plans.